The supplier-quote-request skill in Claude for Manufacturing instructs Claude to quote against the quality clause list at its current revision. The clause list holds the requirements a supplier must meet to be allowed to ship a part. In the skill's view, a superseded clause list produces bids that are not valid, in exactly the way a superseded drawing does. It adds that this error is far less likely to be noticed, because nobody reads the clause list twice.